**The allowlist entry carries the security**

The session allowlist entry is the permission a user grants so that the eval runner command can execute during `/claude-api hillclimb` without a prompt each round. That entry is the loop's security boundary. The harness-integrity gate, which hashes harness files and halts on a mismatch, sits on top as a change detector and does not form a second boundary. An agent able to write anywhere the user can write is beyond the gate's power to stop. For that reason the entry should cover the single runner command for the Claude-powered app's eval and nothing broader.